**Our Claude Desktop users reach models through Bedrock. Can they sign in with our company's OpenID Connect provider instead?**

Yes, on Claude Desktop v2.7032.0 (2026-09-22) and later. That release added `external-idp` as an accepted value of `inferenceCredentialKind`, the managed configuration key that sets the credential type, for the gateway and Bedrock providers. With `external-idp`, users sign in through your organization's OpenID Connect identity provider, which you configure with `inferenceIdpOidc` and `inferenceIdpAuthFlow`, and the app sends the resulting token as the Bearer credential.

Bedrock has one extra requirement. The token goes to a token-validating proxy at the address in `inferenceBedrockBaseUrl`, and the `external-idp` kind requires that setting, so you need such a proxy in place.